The `bypassPermissions` warning dialog in Claude Code can reappear for someone who already accepted it, and the launch command is one place to look. Check whether it passes `--setting-sources` with a value that leaves out `user`. Including `user` makes Claude Code skip the dialog once more, for example:

```bash
claude --permission-mode bypassPermissions --setting-sources user,project
```